**Keeping a pipeline in charge of a plugin release**

Suppose your pipeline should decide which version of an organization-owned Claude Enterprise plugin reaches members. A pin (the plugin's fixed version choice) behaves differently depending on whether claude.ai or the Plugins API last set it, and you cannot read that origin from any field. The fix is to reassert the choice on every run, including runs where the desired version is already live. Each success makes the API the pin's origin once more and cancels the wait of any version held for its content scan. The call is `POST /v1/organizations/plugins/{plugin_id}`.